**Claude for Education: who sets it up and where Canvas fits**

Claude for Education is the Anthropic offering meant for use at universities. Getting it started at an institution is the job of people who hold an Owner or Admin role. Using Claude for Education at a university is treated as a separate topic from that setup work.

One named piece of setup involves Canvas by Instructure. The component that is configured there is called the Claude LTI, and it belongs to Claude for Education. A university that wants Claude set up in Canvas should therefore look for the Claude LTI by that name.

The Claude Help Center groups its guidance on Claude for Education into a collection of four articles, each on its own subject:

- getting started at a university, written for Owners and Admins
- using Claude for Education at a university
- setting up the Claude LTI in Canvas by Instructure
- who owns and manages the data of a Claude for Education account